`program_error` is the `result.error.type` that a Claude Managed Agents (beta) dynamic workflow run reports on `workflow_run.status_ended` when the workflow failed. It covers three situations: the workflow's code failed; the workflow let a failure on one of its threads, or in creating a thread, end the run; or the workflow broke a rule for workflows that is not a limit. Because a thread can fail through a dependency such as the model or an MCP server, `program_error` doesn't reveal whether the workflow's own code or a dependency was at fault.